# Review of a Claude Tag cleanup plan

An administrator proposed four changes to the **Auto-join channels** table, where Claude Tag lists the name patterns of public Slack channels that Claude joins when they are created or renamed. A colleague's comments follow each item.

**"Delete the `launch-*` row so Claude stops joining new launch channels."**
The deletion does more than that. Removing a pattern row detaches the bundles on it (organization-owned holders of credentials), and the environment that the pattern's rule sets goes with them. Check whether the launch channels Claude is already in still depend on those bundles or that environment.

**"Ignore the `proj-*` row. It says Not auto-joined, so it does nothing."**
That reading is only half right. **Not auto-joined** means the auto-join list has dropped the pattern, so Claude joins no new channels for it. The row's bundles still attach in matching channels where Claude is already present. Take the bundles off the row to end that.

**"Remove the `ops-*` row. Nobody remembers adding it to this table."**
Someone may have created it elsewhere. A rule added with **Add a channel rule…** on the **Channels** tab is listed in this table as a row. Look there before removing it.

**"Clearing rows should stop the direct messages I get about channels."**
Use the control in the message itself. Roughly once a week, Claude sends the person who connected the workspace a direct message suggesting public channels to add it to. Select **Stop these suggestions** in any one of them to end them.

Whoever edits these patterns or bundles must be an Owner of the Claude organization.